Each regional edition of a news-digest product was built by a different team in a different language, and all of them stream summaries from the Claude API. The platform lead wants every service to log the specific reason code when a stream fails partway, but the Python line `e.error_code` can't simply be pasted everywhere.

A mid-stream failure arrives as an error event, which can include an error code. Every Anthropic SDK exposes that code under its own name:

- Rust: `error_code()`
- Go: `ErrorCode()`
- PHP: `getErrorCode()`
- Java: `errorCode().orElse(null)`
- C#: `ErrorCode`
- TypeScript: `errorCode`
- Python: `error_code`

The teams read the code through their accessor and compare it with the one they want to handle, such as `"enforced_spend_limit_reached"` for the monthly spend cap. Go and Rust compare with `anthropic.ErrorCodeEnforcedSpendLimitReached` and `ErrorCode::EnforcedSpendLimitReached`. The logging should allow for events that come with no code.